The runbook for a farm-equipment maker's parts-lookup agents covers the yearly credential but has an empty heading for the longer-lived certificate. A developer has been asked to fill it in.

In a self-hosted Claude Managed Agents install on Kubernetes, that certificate belongs to the dispatcher, the component that polls the server for work and gives each session its own sandbox pod. It is valid for 825 days and must be renewed before it expires.

Renewal reuses part of the installation. Return to the install step named "Create the sandboxes' namespace and certificate." Repeat that step's `openssl` command and the two `kubectl` commands that come after it. Finish by restarting the dispatcher:

```bash
kubectl -n cma rollout restart deployment/cma-dispatcher
```

The environment key is a separate item in the runbook, with a validity of 365 days and its own renewal procedure.